**`docker compose exec cma-server ... validate-store`**

`validate-store`, the `cma-server` subcommand that tests a secret manager by creating, reading and deleting a test secret, runs inside the server's container when self-hosted Claude Managed Agents is deployed with Docker Compose:

```bash
docker compose exec cma-server /opt/cma-server/bin/linux_amd64/cma-server validate-store -config /etc/cma-server/config.yaml
```

The binary's path includes the processor architecture. On Arm, change `linux_amd64` to `linux_arm64` and leave the rest of the command as it is.